**A key that is either a string or absent**

When rebuilding an Access Transparency event's entry (its leaf) for the beta transparency log of the Claude Compliance API, some keys have three possible outcomes. A string, including `""`, is copied in as served. A missing key or a `null` produces no key whatsoever. Any other JSON value, such as a number or an object, means the served event should be rejected. This handling contrasts with required fields, which become `null` when missing. It applies to optional fields, of which `user_profile_id` in leaf version `0x02` is the example.